**What changes a Claude token count, and what leaves it alone**

The `input_tokens` value returned by the Claude token counting endpoint is an estimate of a request's input size. Some parts of a request affect how it is computed, and one familiar feature plays no part at all.

The `model` parameter matters first because it selects the tokenizer. The endpoint counts under the tokenizer of the model it is given, so identical messages can yield different totals for different models. Counting the same request with two model IDs and comparing the two `input_tokens` values reveals the gap for a given workload.

The model also determines how thinking blocks, the `"type": "thinking"` content in assistant turns, are treated. Some models keep all prior turns, and on those the thinking from previous assistant turns is included in the input tokens. Other models keep only the last turn; for them the API strips earlier thinking blocks, which then do not count. Thinking that belongs to the current assistant turn does count.

Prompt caching, which reduces cost and latency on repeated prompts by caching prompt prefixes, is the feature that stays out of the calculation. The endpoint produces its estimate without caching logic. A counting request is allowed to contain `cache_control` blocks, so they need not be removed beforehand, but nothing is cached by that call. Caching happens only when a message is actually created.